**Decision guide: which Claude for Nonprofits fundraising skill, and what to bring**

The fundraising plugin in Claude for Nonprofits runs in Claude Cowork and does the first pass on jobs such as locating funders for your cause, checking their eligibility rules, reusing figures from earlier proposals, picking a story for an appeal, and measuring outcomes and spending against an award letter. Three common situations follow.

**Drafts need to sound like your organization.** Choose `/org-voice-guide`, which produces a written guide to your voice. Bring your voice or style guide if you have one, and three to five samples such as newsletters, website pages, grant applications or donor letters. Attach them or let Claude find them in your connected tools. Pick samples for every audience you address, for example donors, funders and the people you serve.

**A program needs money and you don't know whom to approach.** Choose `/funder-and-grant-research`. Describe the program, say which types of funders or opportunities interest you, and share the list of funders you already have so Claude can leave them out. Ask for a short list, which can be ordered with the strongest fit first.

**A funder is waiting to see what its grant achieved.** Choose `/grant-reporting`. It drafts a report that goes goal by goal through the award letter and line by line through the budget. Figures come from your documents with the source cited, and calculated figures show their work. Bring the funder's report form or template, your award letter or grant agreement, your outcomes for the reporting period, and your spending by budget line.

Whichever skill you pick, review Claude's output before you use it.